Mode A of `tres-rollup-review`, a skill in the TRES Finance plugin for Claude Code, is a pre-create quality gate for proposed rollup rules. The `tres-rollup-rules` skill invokes it via the Skill tool. Its instructions load into the same context that already holds the candidate rule objects, so the candidates are not passed as arguments and are read from the conversation above. The skill tells Claude to check the candidates one at a time and produce one verdict line for each. Control then returns to `tres-rollup-rules` Step 2.5.